Access Transparency's feed of `anthropic_access` events, read through the Compliance API, supports one inference when it is empty: Anthropic personnel have not viewed the organization's covered content. The inference stops there. These events track human access only, and Anthropic's automated safety systems and classifiers go on processing content as part of normal operation without generating them, so silence in the feed says nothing about whether automated processing happened.